"The coach just says nothing," a tester reports about a chess-training app built on the Claude API. Move explanations are only a couple of sentences, so the developer had set `max_tokens` to roughly that length. Thinking was later turned on, and some positions now return no explanation at all.

The cause is what `max_tokens` counts. With thinking on, the limit covers thinking tokens and tool calls as well as the visible text. A small value can be used up while the model is still reasoning or writing a call to the app's engine-lookup tool, and the request ends before any answer is written.

The API enforces `max_tokens` on a single response, and the model can't see it. The fix is to raise it above what healthy requests need, counting thinking and tool calls, and to keep it as a backstop rather than a length control.